**Why an MCP request gets no log messages**

A Model Context Protocol (MCP) client following SEP-2575 (2025-06-18) receives no log notifications for a request unless it asked for them on that request; the server is prohibited from sending them otherwise. The `logging/setLevel` RPC no longer does this job in the proposal. A client that wants logs instead puts an explicit `LoggingLevel` value into the request's `_meta` under this optional key:

```ts
"io.modelcontextprotocol/logLevel"?: LoggingLevel;
```

Changes made after SEP-2575 was finalized are covered only by the current specification.